"Done! Tab closed." is what a school-lunch menu aggregator returns after every tab operation, along with a screenshot for good measure. The app runs `claude-haiku-5-5`, and its developer copied the habit from custom tools.

Tab operations in the browser use tool (`browser_toolset_20260801`) follow a stricter pattern. For the four tab management members, `new_tab`, `switch_tab`, `close_tab`, and `list_tabs`, a successful result's `content` is a single `browser_state` block, the structured list of open tabs. No text and no image accompany it. The API composes the wording Claude receives, for example `Closed tab tab-2`.

Failures flip the arrangement. If a tab can't be closed, the executor, meaning the application code that drives the browser, puts ordinary error text in `content`, sets `is_error: true`, and leaves the `browser_state` block out.